**Can I tell from the error alone whether a claude.ai project was deleted? A tag request came back `404`.**

No. The project tag endpoints (in beta, header `ce-project-tags-2026-10-09`) return the same `404` in two situations: when the project was deleted, and when it is protected with trusted devices.

The second case applies to projects in the new projects experience. Such a project can be protected so that people use it only on a device they registered as trusted. Your request authenticates with an Admin API key, which isn't tied to any device, so asking for a protected project's tags produces the error you'd see for a deleted one. The protected project keeps its tags, and no API shows which projects are protected.